**Push and pull: the two channels for watching Claude Managed Agents**

An application that uses Claude Managed Agents (beta) learns about its sessions in two ways. Webhooks push a notice when something happens. Listing sessions and their events pulls the details. Each channel covers a weakness of the other.

The push channel is quick but brief. `session.status_idled` fires each time a session goes idle, for any reason, so it does not tell you that the session needs you. Other webhooks are more specific. `session.budget_reached` and `session.status_terminated` report sessions that reach a budget or terminate. `deployment_run.failed` and `deployment.paused` report scheduled runs that fail to start a session. `vault_credential.refresh_failed` reports MCP OAuth credentials that cannot refresh. Whichever webhook arrives, verify the signature on the delivery.

The pull channel supplies the reason behind an idle notice. List the session's events with `types` set to `session.status_idle`, `order` set to `desc`, and `limit` set to `1`, which returns the most recent idle event. Note the spelling: the event type lacks the final "d" that the webhook name has. When that event's `stop_reason.type` is `requires_action`, the session is waiting on you, and `stop_reason.event_ids` identifies the events that need your answer.

Pulling also serves as a backstop. A webhook delivery can be missed, and an application that only listens would then never hear about a waiting session. List your sessions on a schedule and check the idle ones.